**Decision Guide: Which Scope Changes Part of a Zoom Phone Common Area?**

This guide uses the granular OAuth scopes reference in the Zoom plugin, a partner-built plugin in the anthropics/knowledge-work-plugins repository. A granular scope is the colon-separated string that the reference lists for an endpoint. Each name below is a stem, and the reference lists it with either `:admin` or `:master` appended.

*If the change concerns the common area itself:* "Update common area" uses `phone:update:common_area`. A new pin code needs nothing extra, because "Update common area pin code" is listed with that same scope. To remove the common area entirely, "Delete a common area" uses `phone:delete:common_area`.

*If the change concerns a setting:* the scope depends on the action. Adding a setting takes `phone:write:common_area_setting`, updating one takes `phone:update:common_area_setting`, and deleting one takes `phone:delete:common_area_setting`. Looking at the current settings through "Get common area settings" takes `phone:read:list_common_area_settings`, which is spelled with `list_` and a plural ending.

*If the change concerns phone numbers:* assignment is a write, under `phone:write:common_area_number`, and unassignment is a delete, under `phone:delete:common_area_number`.

*If the change concerns calling plans:* the same split applies. The reference gives `phone:write:common_area_calling_plan` for assigning plans and `phone:delete:common_area_calling_plan` for unassigning a plan.

*If the change comes from a template:* "Apply template to common areas" is listed as `phone:write:apply_template_to_common_areas:admin` or `phone:write:apply_template_to_common_areas:master`, a scope that no other Common Areas endpoint in the reference uses.